**`message_start` in Claude API streaming**

`message_start` is the event that opened a raw HTTP streaming response from the Claude API, according to the Claude Cookbook guide "Retrieval augmented generation" of July 2, 2024, which was written for older Claude 3 models. The event carried a Message object whose content was empty. The content blocks followed afterward, each one delivered through its own start, delta and stop events.